Before a small business acts on research generated by AI, someone should write a prompt rich in context and then judge the result critically. Claude Academy's "AI Fluency for small businesses" has learners practice both steps on real research tasks. The course treats effective prompting and critical evaluation as one cycle drawn from its 4D Framework, called the Description-Discernment loop.